A leftover `AWS_BEARER_TOKEN_BEDROCK` in the shell makes the beta Anthropic Terraform provider stop when it manages Claude Managed Agents on Amazon Bedrock, so that variable has to be cleared. The identity running Terraform matters too: it should be an IAM role rather than an IAM user. The configuration sticks to Amazon Bedrock types, omits `organization_id`, and names the account and region through declared variables:

```hcl
provider "anthropic" {
  aws_account_id = var.account
  aws_region     = var.region
  platform       = "bedrock"
}
```

All of these rules come with `platform = "bedrock"`.